A travel-itinerary builder is drawing up a budget sheet and has shortlisted Claude Fable 5.2 and Claude Sonnet 5.6. The developer needs to see where the two actually differ.

Size limits match: each has a 1M-token context window and 128K max output on the synchronous Messages API. Both also have always-on adaptive thinking, in which the model decides how much to think, steered by the effort parameter. The differences are these:

| Model | Input / output per million tokens | Default effort (Claude API) | Reliable knowledge cutoff |
| :---- | :---- | :---- | :---- |
| Claude Fable 5.2 | $8 / $40 | `high` | Jun 2026 |
| Claude Sonnet 5.6 | $2 / $10 | `medium` | Oct 2026 |

Claude Sonnet 5.6 costs a quarter as much per token and has the later cutoff, which fits the app if price and recent knowledge decide the choice.